**Worked example: an existing project brings its documents into SpecSheriff**

Consider a team whose repository already holds a requirements document, some design notes, working code and tests. The team wants these tied together and uses SpecSheriff, the spec-anchored development plugin in the Claude marketplace. The plugin provides skills, the SpecSheriff guidelines and the SpecSheriff tools, whose purpose is to hold a specification, its tests and its code to one another.

The existing material is the job of the `spec-adopt` skill. Requirements and design notes are among the documents that it converts into nodes of the specification, and an existing specification would qualify too. For the code and tests, the skill uses SpecTags to bind them to the rules.

Suppose that a developer then drafts a new node. The `spec-review` skill is meant for use whenever a node is drafted or changed, among other cases, and it describes how to work with the specification's owners. The node is drafted, shown and approved. If three nodes need attention, they are handled one node at a time.

The plugin also includes three hooks, which run at set points during this work. When the developer's session starts, `SessionStart` runs. Ahead of a tool call comes `PreToolUse`, and `PostToolUse` follows once the tool call has been made.